After learning that `@Claude !restart` stops being a command when words follow it, a support engineer named Kofi assumed that nothing could ever be typed after a `!` word. He wondered how he was supposed to include his comments when sending feedback, or ask about the routines of a different channel.

Some Claude Tag commands, the exact `!` words sent right after `@Claude`, do take more input:

- `!fast` runs alone or with `on` or `off`. It controls fast mode, which gives faster output at a higher cost per token. Any other text after it makes the message an ordinary prompt.
- `!feedback` and `!fork` accept text after the command.
- `!scheduled` accepts a channel mention or ID.

```text
@Claude !fast off
@Claude !feedback The summary skipped the last ticket
```

By contrast, `!help`, `!configure`, `!restart`, `!status`, `!mute`, and `!unmute` must stand alone.